**Safety Case and Transcript storage: select it or leave it empty**

**Safety Case and Transcript storage** is a bucket setting on a workspace's **Data retention** page in the Claude Console, part of Enterprise Frontier Safeguards (EFS, in beta). On Claude Platform on AWS, select your bucket here in addition to **Sealed Safety Data storage**. On Claude Platform, the setting is optional, and you can choose your bucket if it can receive Transcripts and Safety Cases. Leaving it empty on Claude Platform means that your team gets Safety Cases only if the organization has access to the Safety Cases API.